**Q: I've built reporting dashboards before. Which metrics does the email agent demo's analytics design keep, and when do they refresh?**

The Email Analytics Dashboard example in the demo's UI State and Components Specification (anthropics/claude-agent-sdk-demos; a design spec, not shipped behavior) stores seven fields under the state ID `email_analytics`:

```typescript
initialState: {
  volumeByDay: {},
  volumeByHour: {},
  volumeBySender: {},
  responseTimeByContact: {},
  avgResponseTime: 0,
  unreadCount: 0,
  totalEmails: 0
}
```

Refreshes are driven by `analytics-tracker-listener.ts`, a listener that updates this state on every email event. Two actions come with the example: `filter-analytics.ts` filters by date range, and `export-analytics.ts` exports a report.